`analyze_citeseq`, the CITE-seq pipeline in the totalVI reference of the scvi-tools skill in Anthropic's Bio-Research plugin, begins by keeping only cells found in both the RNA and protein data. It places the protein matrix in `obsm["protein_expression"]` and the names in `uns["protein_names"]`. Quality control follows: mitochondrial genes are flagged by the prefixes MT-, mt- and Mt- to cover human and mouse, cells need `pct_counts_mt` below 20, and genes must appear in at least 3 cells.

```python
common_cells = adata_rna.obs_names.intersection(adata_protein.obs_names)
adata = adata_rna[common_cells].copy()
adata_protein = adata_protein[common_cells].copy()
```